A developer searching the Claude Managed Agents stop reasons for something like "interrupted" will not find one. A turn halted partway by `user.interrupt` closes with the same value as a turn the agent finished unprompted: `stop_reason: end_turn`. The reliable way to tell them apart lives in the client. Note the moment the interrupt is sent, and have the loop that drains the session's events consult that note before it treats the work as finished.